Picture an operator who points a self-hosted Claude Managed Agents server at a new bucket and expects last month's uploads to show up inside it. They won't, because nothing moves them there: their contents still sit in the bucket or directory that was in use when they were stored. That old location therefore has to be kept. The rule of the preview Files API is that files stay in their first store, with an old bucket readable while access lasts and an old directory returning `500` errors until it is the store again.